Identifying Content Opportunities is a five-item list in the competitive-brief skill of Anthropic's marketing plugin (knowledge-work-plugins repository). Topics competitors cover that you do not are potential gaps in your content strategy. Topics you cover that they do not are potential differentiators to amplify. Formats they use that you do not are format gaps that could reach new audiences. Audience segments they address that you do not are underserved audiences. Search terms they rank for that you do not are SEO content gaps.